Text pasted into a terminal can hold characters that never show on screen, so a prompt might contain instructions its sender never read. Claude Code guards against this by removing invisible Unicode characters at the moment you press Enter, ahead of sending. Zero-width spaces, bidirectional controls and tag characters are examples of what gets dropped, both from the visible prompt and from pasted content collapsed into a pasted-text reference. Emoji sequences retain their selectors, and Persian and Indic text retains its joiners, because Claude Code leaves those in place.